**`name` and `type` on a custom tool in the Claude Messages API**

`name` is a required field of a custom tool definition in the Claude Messages API `tools` array. It is how the model calls the tool and how the tool appears in `tool_use` content blocks. The value must be 1 to 128 characters long and match this pattern:

```
^[a-zA-Z0-9_-]{1,128}$
```

`type` on a custom tool is optional. When present, it may be `"custom"` or null.